Both buttons on a used-book marketplace's admin page went dead at once. The bulk job grading seller photos had used up its spending limit, and now Resume fails with a 400 and so does Abandon. The developer expected at least Abandon to work, since quitting sounds free.

The job is a set of dynamic workflow runs in a Claude Managed Agents (beta) session. Continuing runs and stopping runs use the same mechanism: a `user.message` that asks the agent to do it. While the session is `idle` with `budget_reached`, any `user.message` returns 400, so both actions are blocked together.

Each button needs a step in front of it. Raise the session's budget or remove it, then send the message asking the agent to continue or to stop its runs. Sending `user.interrupt` is no shortcut for Abandon, because an interrupt ends no run.